Nasrin administers a Claude apps gateway for an engineering consultancy. One developer belongs to both the structural team and the tooling team, each with its own policy, and only the first matching policy takes effect for him. Nasrin wants both to count.

Claude Code 2.1.316 added a mode to the gateway that does this:

```
managed.policy_mode: layered
```

In layered mode, every policy that matches a developer applies, not only the first. Each matching policy is merged over the ones listed below it.

List order therefore still matters for Nasrin. If she lists the structural policy above the tooling policy, both apply to the developer, and the structural policy is merged over the tooling one. Reversing the order merges the tooling policy over the structural one.